**CentOS 9 repositories for the Zoom Meeting SDK**

CentOS 9 has an extra setup step in the Meeting SDK Linux reference of the partner-built Zoom plugin (anthropics/knowledge-work-plugins): enabling required repositories. The first command enables `crb`, and the second installs `epel-release` and `epel-next-release`. The reference places this step after the build essentials and before the XCB libraries.

```bash
sudo dnf config-manager --set-enabled crb
sudo dnf install epel-release epel-next-release
```